# How to Start Up a Zoom Meeting SDK Bot on Linux

These steps follow the "Transcription Bot (Linux)" guide from the partner-built Zoom plugin for Claude (repository anthropics/knowledge-work-plugins), which builds a production-ready bot that automatically transcribes Zoom meetings with the Meeting SDK for Linux.

**Prepare two tokens.** A JWT token, generated from the app's client ID and client secret, authenticates the SDK. An OBF token is for joining external meetings.

**Initialize the SDK.** Include the two headers, apply the namespace macro, and fill an `InitParam` with the web domain, default logging and the heap memory mode for raw audio data. Exit if `InitSDK` returns anything other than `SDKERR_SUCCESS`.

```cpp
#include "zoom_sdk.h"
#include <glib.h>

USING_ZOOM_SDK_NAMESPACE

InitParam init_params;
init_params.strWebDomain = "https://zoom.us";
init_params.enableLogByDefault = true;
init_params.rawdataOpts.audioRawDataMemoryMode = ZoomSDKRawDataMemoryModeHeap;

SDKError err = InitSDK(init_params);
if (err != SDKERR_SUCCESS) {
    std::cerr << "InitSDK failed: " << err << std::endl;
    return 1;
}
```

**Authenticate.** Assign the JWT token to an `AuthContext`, create the authentication service, register an `IAuthServiceEvent` delegate with `SetEvent`, and call `SDKAuth`.

```cpp
AuthContext auth_ctx;
auth_ctx.jwt_token = jwt_token_from_step1;

IAuthService* auth_service;
CreateAuthService(&auth_service);
auth_service->SetEvent(new MyAuthDelegate());
auth_service->SDKAuth(auth_ctx);
```

**Join from the callback.** The result arrives in the delegate's `onAuthenticationReturn` method, and the bot joins only when it equals `AUTHRET_SUCCESS`. The `JoinParam` uses the `SDK_UT_WITHOUT_LOGIN` user type, with meeting number, display name and password set in `param.withoutloginuserJoin`. This excerpt omits the audio, video and OBF token fields that the guide also sets before joining.

```cpp
void onAuthenticationReturn(AuthResult ret) override {
    if (ret == AUTHRET_SUCCESS) {
        JoinParam join_param;
        join_param.userType = SDK_UT_WITHOUT_LOGIN;
        auto& params = join_param.param.withoutloginuserJoin;
        params.meetingNumber = 1234567890;
        params.userName = "Transcription Bot";
        params.psw = meeting_password;
        meeting_service->Join(join_param);
    }
}
```